On AWS, three routes to Claude support schema-enforced tool calls: Amazon Bedrock, Amazon Bedrock (bedrock-runtime) and Claude Platform on AWS. Google Cloud adds two, the Anthropic managed and the Google managed versions of Claude Models on Google Cloud. Microsoft Foundry and the Claude API itself complete the list. In all of these places the enforcement comes through the Messages API, under the name strict tool use (`strict: true` on a tool).